# Architecture decision record: Java or Go for the MCP resource worker

**Context.** A new worker reads resources from a local Model Context Protocol (MCP) server. Some resources go into Claude API messages as content blocks, and others become file objects for upload. The Anthropic SDK's client-side MCP helpers perform both conversions. Our existing backend runs on Java 8 with `com.anthropic:anthropic-java`.

**Option 1: Java.** The helpers aren't in the base dependency. They live in `com.anthropic:anthropic-java-mcp`, which is added next to `anthropic-java` in Gradle or Maven (for example, both at 3.27.0). That artifact requires Java 17 or later, so the Java 8 runtime that suits the base SDK isn't enough. The calls would be `BetaMcp.mcpResourceContents(resource)` for content and `BetaMcp.mcpResourceFiles(resource)` for files.

**Option 2: Go.** The helpers sit in the Anthropic Go SDK's `mcp` subpackage, which builds on the MCP Go SDK:

```bash
go get github.com/anthropics/anthropic-sdk-go/v2/mcp
```

The calls are `mcp.ResourceToBlock(resource)` for a content block and `mcp.ResourceToFile(resource)` for a file object.

**Decision.** Go, since the Java 17 upgrade isn't scheduled.

**If another team reimplements the worker**, the equivalent pairs are:

| Language | Content block | File object |
| --- | --- | --- |
| Python | `mcp_resource_to_content(resource)` | `mcp_resource_to_file(resource)` |
| TypeScript | `mcpResourceToContent(resource)` | `mcpResourceToFile(resource)` |
| C# | `BetaMcp.ResourceToContent(resource)` | `BetaMcp.ResourceToFile(resource)` |
| PHP | `BetaMcp::resourceToContent($resource)` | `BetaMcp::resourceToFile($resource)` |
| Ruby | `Anthropic::Mcp.resource_to_contents(resource)` | `Anthropic::Mcp.resource_to_files(resource)` |